**Keeping only significant genes after scVI differential expression**

Narrowing scVI differential expression output to significant genes takes two conditions in the scvi-tools skill of Anthropic's bio-research plugin, and both must hold. One is a True/False flag that must be True. The other is a numeric value whose magnitude must exceed 1, so values above 1 and values below -1 both pass. In the skill's scRNA-seq integration reference, the flag is the column `is_de_fdr_0.05` and the numeric column is `lfc_mean`.

```python
# de_results comes from model.differential_expression(...)
de_sig = de_results[(de_results["is_de_fdr_0.05"] == True) & (abs(de_results["lfc_mean"]) > 1)]
```